A game studio generates character dialogue through the Claude API. A producer has collected eight cost-cutting ideas and wants each one tested against the studio's quality checks this sprint.

Testing is not free: every run that exercises the model spends real API money, plus the team's effort. In a Claude API cost-optimization pass, each idea is a lever with a savings ceiling, the most it could save. A lever does not earn an eval cycle (a test run against the project's quality eval) when its ceiling is a small fraction of the bill, or when it would not repay the runs and effort needed to validate it. The studio's developer ranks the eight by ceiling, shows the profile evidence behind each number, and states where the shortlist stops. Dropping several is expected, since most levers will not earn a place on any given workload.